**Reranking in Summary Indexed Documents**

Reranking is the fourth step of Summary Indexed Documents, the document-level Retrieval-Augmented Generation method in the Claude Cookbook guide "Summarization with Claude" (August 7, 2024), and it is optional. It comes after a model has scored each document summary for relevance to the query. Reranking techniques further refine and compress the top-K results, the K best-scoring ones, so that the most concise and relevant information is presented to the model.